**Which signal to trust: comparing views of a paused agent on self-hosted Claude Managed Agents**

After a pause on a self-hosted Claude Managed Agents server, an operator has several places to look, and each one answers a different question.

| View | What it tells you | Caveat |
|---|---|---|
| Console agent label | **Pausing…** or **Paused** | Describes the agent, not each session |
| Console session label | Can read **Idle** | May not reflect the pause under either agent label |
| Agent `status.type` from the API | `pausing` or `paused` | Covers only what the server recorded about the agent's own sessions |
| Session `status` from the API | An object like the agent's, for each session that hasn't ended | No longer a string |
| Containers or pods | What still runs | A sandbox can outlast `paused` |

The API views come from a short script with the Python SDK, which reads the status safely:

```python
client = Anthropic()

agent = client.beta.agents.retrieve("agent_local_011CYm1BLqPXpQRk5khsSXrs")
print(agent.to_dict().get("status"))

for session in client.beta.sessions.list(agent_id=agent.id, include_archived=True):
    print(session.id, session.environment_id, session.status)
```

Who runs the script affects the output. An administrator sees all of the agent's sessions, and other callers don't, so a short list from a non-administrator doesn't prove that few sessions exist.

Porting the script to another language needs care. Monitoring code that expects a string in a session's `status` field (`Status` in C# and Go) receives an object during the pause. With the C#, Java, PHP, Ruby, and Rust SDKs, reading that field can throw an error.